**Adding candidates and positions to Breezy Hire through Claude**

Adding records to Breezy Hire from Claude is covered by five tools. Going by their names, two add a candidate (`add_candidate` and `add_candidate_by_resume`), two add a candidate's document or scorecard (`add_candidate_document` and `add_candidate_scorecard`), and one adds a position (`add_position`). All five belong to the tool list of Breezy HR MCP, a plugin on the Claude marketplace.